A chess coaching app asks Claude for an exhaustive opening repertoire. The reply hits its length limit, and the developer searches the JSON for the finished part and for whatever lets the answer carry on.

When a request enables Resumable Messages, a Claude API beta (header `resumption-2026-10-08`), a paused response separates those two things. `content` holds only complete blocks. `stop_details.resumption` holds the resumption token, the value that a later request sends to continue the turn. In this excerpt, a thinking block finished and the text block did not:

```json
{
  "content": [{ "type": "thinking", "thinking": "", "signature": "EqQBCgIYAhIM..." }],
  "stop_reason": "max_tokens",
  "stop_details": {
    "type": "max_tokens",
    "resumption": { "type": "available", "token": "Er0BCkYIBxgC..." }
  }
}
```

The type `available` tells the app that it can resume. Unfinished output is absent from `content` and appears in `incomplete_content`, which is informational and is not sent back.